**`POST /v1/deployments` (Create Deployment)**

`POST /v1/deployments` is the Create Deployment endpoint of Managed Agents, a beta part of the Claude API. A call to it creates a deployment, which names an agent, an environment and a list of initial events. Those choices apply to the sessions created from the deployment. The endpoint accepts three headers, and all of them are optional: `anthropic-version` (a string), `anthropic-beta` (an array of `AnthropicBeta` values) and `anthropic-workspace-id` (a string).